The owner of a small translation agency keeps her working documents in Notion and wants her prospect emails there too. The outreach-composer skill in Anthropic's small-business plugin handles this through the owner's stored output preference. For a preference of docx, md, notion or canva, it tells Claude to deliver the same content in that form:

- a DOCX or markdown file;
- a Notion page created through the connector, in a named destination and never overwriting;
- a Canva Doc created through the Canva connector, as a new design each run, named with the date, with tables turned into lists.

If Notion or Canva is not connected, Claude is to fall back to the visual artifact, the default HTML page, and say that the missing connection is the reason. Whichever format she receives, the recap and the approval question stay in chat.